When prompt caching is enabled on a Claude API request, processing follows one of two paths. The system first checks whether the prompt prefix, up to the specified cache breakpoint, is already cached from a recent query. If it is, the cached version is used, which lowers processing time and cost. If it is not, the full prompt is processed, and the prefix is cached once the response starts.